OpenTelemetry spans come out of the Anthropic Go SDK at a rate of one for each request that the SDK sends. A span is the record of a single operation in a trace. The behavior has one condition: the Go application must have registered an OpenTelemetry tracer provider. The spans can then be sent to an observability platform.